`published_key_files` is the self-hosted Claude Managed Agents setting to look at during a planned change of the agent identity signing key, the key that signs tokens naming agents. In such a change, publish the new key and wait until every receiver (MCP server or gateway) has it before your servers sign with it. The old key stays published until its tokens expire.